`display_pdf` is the tool in the view-pdf skill (Anthropic's pdf-viewer plugin) that opens a PDF in the interactive viewer. It accepts these parameters:

```
url                 local file path or HTTPS URL
page                initial page (optional, default 1)
elicit_form_inputs  if true, prompts the user to fill form fields before displaying
```

The tool returns a `viewUUID`, the identifier of the opened viewer. When the PDF has fillable fields it also returns `formFields`, listing each field's name, type, page and bounding box, and those coordinates can be used for signature placement.